When an admin on Claude Enterprise enables Claude in Slack and requests are still declined, the organization's encryption setup can explain it. Under that same setup, no organization setting brings back Claude smart reports, the beta Claude Code contribution metrics from GitHub, or the beta Claude Security product. These features are all off in organizations that use CMEK, meaning customer-managed encryption keys.